# Decision guide: where to send `!fast` in Claude Tag

In Claude Tag, the Slack version of Claude, `@Claude !fast` enables fast mode (faster output, higher cost per token) for one session. Each thread Claude takes part in has its own session, and some channels have an extra session that Claude uses at the top level, outside any thread. The place you send the command decides which one changes.

**You want one ongoing thread to go faster.** Send `!fast` inside that thread. Only its session changes.

**You are about to ask for something in a channel thread Claude hasn't joined.** Send `!fast` there first. It starts the thread's session in fast mode, moving it to the newest Opus model you can use if it would otherwise be on a non-Opus model, so the next request is fast from the start. The speedup depends on that Opus version supporting fast mode.

**You want faster work at the channel's top level.** Send `!fast` outside any thread. The channel's session changes and thread sessions keep their speed. If the channel has no session of its own, Claude answers `No session is running in this channel.`, and you should use a thread.

**You are in a direct message.** The command works only within a thread where Claude is already working.

Everyone in the conversation sees the confirmation. At the top level it says "channel" where it would otherwise say "thread", and it arrives as a reply beneath your command. Turn channel-level fast mode off with `@Claude !fast off` at the top level, not in that reply thread. The reply `No session is running here, so there is nothing to switch.` means `!fast off` landed in a thread where Claude has no session.